**Session threads: GA on the newer Claude models, or still beta? What do I need to send?**

Still beta, and the choice of model doesn't change that: session threads in Claude Managed Agents are in beta on every model. A session thread is where one agent of a multiagent session does its work, with its own event stream at `/v1/sessions/{session_id}/threads/{thread_id}/stream`. Threads are always on in Managed Agents, so there is nothing to enable for them. The one required beta header is `managed-agents-2026-04-01`. Beta headers give access to experimental features and new model capabilities before those become part of the standard API.